**Yes, install** is the choice in Claude Code's **LSP plugin recommendation** dialog that accepts the offer. Claude Code then installs the named code intelligence plugin, which connects it to a language server already on your `PATH`, for your user account. Watch for the message `restart to apply`: if it shows, the language server loads only after you start a new session.